**Q: I'd like a default model for Claude Code, but honestly I have no idea whether to edit .zshrc or .bashrc. How can I tell?**

Find out which shell your terminal runs before you edit anything:

```
echo $SHELL
```

An output of `/bin/zsh` means you are on zsh, the default shell on macOS, so your `ANTHROPIC_MODEL` setting belongs in `~/.zshrc`. An output of `/bin/bash` means you are on bash, the default on Linux, so the setting goes in `~/.bashrc`. `ANTHROPIC_MODEL` is the environment variable that holds the ID of the model Claude Code should use by default in terminal sessions, such as `claude-opus-5-5` for Opus 5.5.